A junior engineer inherited a half-built Zoom meeting bot and found two credential variables in its config. He assumed one was a leftover duplicate and nearly deleted it.

Both are needed, according to the "Transcription Bot (Linux)" guide in the partner-built Zoom plugin for Claude. A Zoom Meeting SDK Linux transcription bot uses two tokens with different jobs. The JWT token is for SDK authentication and is generated from the app's client ID and client secret. The OBF token is for joining external meetings and comes from the Zoom REST API.

The guide's JWT example posts to a placeholder auth service:

```bash
curl -X POST https://your-auth-service.com/generate-jwt \
  -d '{"client_id": "YOUR_CLIENT_ID", "client_secret": "YOUR_CLIENT_SECRET"}'
```

In the C++ code the two tokens go to different places: the JWT to `auth_ctx.jwt_token`, and the OBF token to `params.app_privilege_token` when joining.